# Glossary: Terms from Spotify's Code Automation Work

These entries follow the Office Hours conversation between Boris Cherny, creator of Claude Code, and Niklas Gustavsson, Spotify's Chief Architect and VP of Engineering.

**Component.** A unit of Spotify's code base, which is divided into many thousands of them. Each belongs to one team that is fully responsible for it and that probably designed and implemented it and operates it. Before fleet management, Gustavsson said, that team was in the loop for every change merged to its code. Since it could check each pull request if needed, test automation was in some cases a bit sloppy.

**Fleet management.** Spotify's infrastructure for applying a change across its entire code base, instead of asking every team to perform it manually.

**Deterministic migration script.** A program that edits code by fixed rules. Gustavsson noted that one API method may be called in five different ways, such as in a lambda, so each Spotify script grew to thousands of lines of edge-case handling. Cherny pointed out that aliasing an API to a variable makes variable and state tracking necessary.

**Honk.** Spotify's internal agent. Its original purpose was automating code changes and scheduling and orchestrating them across all of Spotify's repositories. Engineers soon saw that it was useful elsewhere, for instance by mentioning it on Slack and having it do a task. Gustavsson said it has since grown into a much more ubiquitous tool at the company.

**Simulator integration.** Spotify's pairing of the iOS simulator with Claude. Gustavsson said it automates things like moving straight from Figma designs to UI implementations, and that Spotify has been using it to port its TV apps from its iOS apps.